**"Calculate Sample Size" in Step 4 of the clinical-trial-protocol skill**

"Calculate Sample Size" is a stage within Step 4 of the clinical-trial-protocol skill in Anthropic's life-sciences repository. Its opening instruction to Claude is: "BEFORE generating Section 9, perform sample size calculation." Two earlier parts of the protocol supply the inputs. The primary endpoint description comes from Section 3 (Objectives and Endpoints), read from `waypoints/02_protocol_draft.md`, and the study design comes from Section 4 (Study Design).